Changing `thinking` or `tool_choice` between two Claude API turns that share the same `model`, `system` and `tools` has no `*_changed` type of its own in cache diagnostics. The same holds for `context_management`, `output_config`, `output_format` and the set of active `anthropic-beta` headers. A very long conversation whose divergence is past the comparison horizon gets the same result. The request itself completes normally, and the `cache_miss_reason` type returned is `unavailable`.